A map works and a slice index fails when matching batched Claude output to its inputs, because the Message Batches API returns results in any order. A Go program can store its prompts under the identifiers it assigned at submission and look each one up as items stream in from `client.Messages.Batches.ResultsStreaming`. In the Anthropic Go SDK, the outcome is in `Result` and the lookup key is `CustomID`.

```go
prompts := map[string]string{"request-1": "Summarize climate change impacts"}
for stream.Next() {
    result := stream.Current()
    fmt.Println(result.CustomID, prompts[result.CustomID])
}
```